Sector overlays are additions to the 8-category framework in the launch-review skill of Anthropic's product-legal plugin (claude-for-legal repository). The skill describes that framework as enterprise-SaaS-shaped and supplies overlays for eight sectors: children/minors, gaming/loot boxes/in-game currency, financial/fintech, health, education, employment/HR tech, government/public sector, and consumer/retail/marketing. When a launch involves one of them, Claude is told to ask the overlay question alongside the base-framework question for each affected category, and to surface the sector-specific regime before calibrating severity.